**Setting up credentials for a new Ruby service that calls Claude. What's the minimum, and are there catches with certain key types?**

The minimum is the `ANTHROPIC_API_KEY` environment variable. The Anthropic Ruby SDK uses it by default, so these two clients are equivalent:

```ruby
anthropic = Anthropic::Client.new(api_key: ENV["ANTHROPIC_API_KEY"])
anthropic = Anthropic::Client.new
```

The catch concerns the key's scope. If your key is a personal or service account key scoped to the organization, you also have to set the workspace ID in the `anthropic-workspace-id` request header. The Ruby SDK has a per-request option for selecting the workspace.

An API key isn't the only way to authenticate. Workload Identity Federation is another option on the Claude Platform.